# Worked example: a skill call and a compaction under sec-default

Suppose a developer runs Claude Code where the sec-default mod, the security default for organizations, is seated outermost. The developer has installed a plugin, which sits in the user tier and hooks `session.append`, `tool.call` and `session.compact`.

**Step 1: the developer sends a prompt.** The prompt's row goes through `session.append` and passes as the chain leaves it, as do responses and tool results. A reminder the engine injects, or context a settings hook adds, arrives through the `attachment` or `hook-context` door and is kept as made.

**Step 2: the Skill tool is called.** The skill's body enters by the `tool-message` door, and sec-default keeps that row as made. Only the Skill tool's rows are held at this door. The hold stops rewording in transit and nothing more. The plugin's `tool.call` hook can still answer for the Skill call or swap `input.skill`, as it can for any tool, and `allowManagedModsOnly` closes that opening.

**Step 3: a Stop hook gives feedback.** Those words are a note the engine makes, so they are not held. A note from the developer's plugin is not held either, while a note from an organization's plugin is.

**Step 4: the plugin asks for a compaction.** The request is allowed and the engine performs it. The plugin's own compaction hook does not run, because `session.compact` continues past the user tier whole, and no conversation it offers as a substitute is installed. The summary, the boundary and what `/compact` printed come through the `compaction` door and are stored as made.